Static analysis of the Anthropic SDK for Java draws on an allowlist configuration and a set of custom Java-interop rules, with pre-existing findings baselined for each module. The tool is detekt. In the anthropics/anthropic-sdk-java repository, the per-module baselines sit under `config/detekt/`, the custom rules are in `anthropic-java-detekt-rules`, and the allowlist is the file `config/detekt/detekt.yml`.